**Weak and strong synthesis compared, according to Anthropic's synthesize-research skill**

Anthropic's product-management plugin (GitHub repository anthropics/knowledge-work-plugins) contains a skill, synthesize-research, that directs Claude in making sense of user research. Its tips can be read as contrasts between a habit to avoid and a practice to follow.

| Question | Habit to avoid | What the skill asks for |
|---|---|---|
| Where does the story come from? | Forcing findings into a predetermined narrative | Letting the data speak |
| How is conflicting data handled? | Treating contradictions as inconvenient | Treating them as interesting, since they often reveal distinct user segments |
| How many themes are reported? | 20 weak findings | 5-8 strong findings |
| How specific is the advice? | "Improve onboarding" | "Add a progress indicator to the setup flow" |

The first two rows concern fidelity to the evidence. A narrative fixed before the analysis leaves no room for results that point elsewhere, and the skill wants the findings to come from the data instead. Contradictions receive similar treatment: when participants disagree, the skill's view is that the disagreement frequently points to separate groups of users, which it calls segments.

The last two rows concern usefulness to the reader. On themes, the skill tells Claude to resist the temptation to produce too many. On recommendations, its standard is that they be specific enough to act on. It labels "Improve onboarding" not actionable and the progress-indicator wording actionable.